The `k12-lesson-plan-creation` skill, published in Anthropic's k12-teacher-skills repository, names two Learning Commons Knowledge Graph tools as available for English Language Arts (ELA) lessons. The first, `find_standard_statement`, resolves the academic standard. The second, `find_learning_components_from_standard`, returns sub-skill descriptions for that standard. Both apply only when the Knowledge Graph tools are available to Claude.